# Review Comments: A Cost-Cutting Proposal for a Claude Managed Agents Code Search

The proposal under review covers a defect search over a large Python corpus and makes four claims. The comments cite Anthropic's internal defect-search benchmark on Claude Managed Agents (130 planted defects, mean F1 and USD cost per run; a point is 0.01 of F1).

> "Setting effort to `low` is a small quality loss on any model."

Not on any model. Effort trades cost for intelligence, and the exchange rate varies. Claude Fable 5.2 alone lost just 4.3 points between `high` and `low` and cost 37% less. Claude Opus 5.5 alone went from 0.827 at `medium` to 0.489 at `low`, as cost fell from $200 to $38. The gentle step for Opus 5.5 was `high` to `medium`: 2.3 points for a 15% saving.

> "Leaving effort unset puts Sonnet and Haiku on equal terms."

It does not. In the benchmark, the default was `high` on Claude Sonnet 5.5 and `medium` on Claude Haiku 5.5. State the level beside each result.

> "Our sessions don't think, because we never enabled thinking."

Thinking is on by default on Claude Managed Agents, and the model itself picks when to think.

> "A Fable orchestrator will get more out of Sonnet subagents."

An orchestrator is the model that delegates parts of the work to subagents. With Sonnet 5.5 subagents and the orchestrator at `high`, the choice barely moved the score: Claude Fable 5.2 got 0.833 for $165, Opus 5.5 got 0.831 for $139, and Claude Fable 5.1 got 0.825 for $172. Each exceeded Sonnet 5.5 alone, at 0.760 for $103. Please justify the extra spend over Opus 5.5 with a test on our own corpus.